Claude Sonnet 5.5 supports all five effort levels (`low`, `medium`, `high`, `xhigh` and `max`) and defaults to `high` on the Claude API. Effort controls how many tokens the model spends on a response. The levels are calibrated differently from those of Claude Sonnet 5, so a given level doesn't produce the same amount of thinking. Run a fresh effort sweep on your evals instead of carrying the old setting over.